**Does the review-reputation example draft replies to happy reviews as well, or am I misremembering?**

You remember correctly. The example report for the review-reputation skill, in the small-business plugin of Anthropic's knowledge-work-plugins repository, lists three unanswered Google reviews for Okonkwo Mechanical, oldest first: three stars on Jun 18, one star on Jul 12 and five stars on Jul 20. Each has a draft reply in the owner's voice and ends with the same prompt. The five-star entry looks like this:

```
★★★★★  Google · Jul 20 · L. Okafor
"Marcus went into a crawlspace I wouldn't send anyone into. Runs perfect."

Draft reply:
  Thanks — I'll pass that to Marcus. He mentioned that crawlspace. Give us
  a shout when it's time for the fall check. — Ray

Post this, edit it, or skip it?
```

The owner, Ray, approves the three replies one at a time.